**Three mistaken beliefs about Claude tool use, corrected**

*"Claude executes my tool and tells me the result."* For a tool that a developer defines, such as `create_calendar_event`, the traffic runs differently on the Claude API. Claude sends a `tool_use` content block, which asks for a call and supplies the tool name, an `id` and the `input`. The developer's code performs the work and replies with a `tool_result` block. Requests flow from Claude to the application, and results flow from the application to Claude.

*"Failures need a special block type."* A failure uses the same `tool_result` block as a success. These two Python dictionaries show both cases, where `block` is the `tool_use` block, `result` is the tool's return value and `exc` is a caught exception:

```python
succeeded = {
    "type": "tool_result",
    "tool_use_id": block.id,
    "content": json.dumps(result),
}

failed = {
    "type": "tool_result",
    "tool_use_id": block.id,
    "content": str(exc),
    "is_error": True,
}
```

The error message goes in `content`, and the `is_error` flag alone distinguishes the failure. In Anthropic's "Build a tool-using agent" tutorial, `claude-opus-5-6` receives "Too many attendees (max 10)" in this form. The expected reply explains the limit and offers to split the meeting into two sessions.

*"Switching to the tool runner changes what the agent produces."* The tool runner is the SDK abstraction that runs the tool loop automatically, called in Python through the beta namespace as `client.beta.messages.tool_runner()`. In the same tutorial, the tool runner version of the calendar agent gives the same output as Ring 3, one of the stages with a hand-written loop. What changes is the code: about half the lines, no loop to maintain, and a schema kept next to the tool's implementation.